Students change, a teacher's context shifts and AI tools change too. When any of these happens, the ethical commitments a teacher wrote for AI use are due for a revisit. That expectation comes from AI Fluency for K-12 Educators on Claude Academy, whose lesson on ethics and responsible use treats ethical AI use as an ongoing practice. The personal ethical stance drafted in that lesson is something to come back to, not a document written once and finished.